Between clients, salon owner Renée reads things on the spot. She wants her growth check where she asked for it, with the steps easy to find, and she dislikes being asked repeatedly where to put a document. The marketing-monday skill in Anthropic's Small Business plugin specifies its output as one page in chat, with the three actions last. Renée can read the week's growth numbers, customer themes and competitor changes, then find what to do at the bottom. The skill tells Claude to offer once to save the brief as a file or post it to Slack, and then to stop asking. If Renée wants her front-desk team to see it in Slack, she can accept that single offer.